A compaction block is what the Claude API returns to carry the summary of older turns, and the two beta kinds of compaction handle it differently on the next request. After compaction on demand, the developer places the returned block first in `messages`, where it replaces the messages that it summarizes. After compaction at a token threshold, the developer appends the response as usual, and the API drops whatever came before the block.